**Q: My understanding is that every statement in an answer from the enterprise-search plugin has to trace back to something it found. Is that accurate?**

Yes. The knowledge-synthesis skill in Anthropic's enterprise-search plugin (anthropics/knowledge-work-plugins) states: "Every claim in the synthesized answer must be attributable to a source." It uses two forms. Direct references get inline attribution, where ~~cloud storage is a placeholder for a connected tool:

```
Sarah confirmed the REST approach in her email on Wednesday.
The design doc was updated to reflect this (~~cloud storage: "API Design Doc v3").
```

For completeness, the answer also ends with a "Sources:" list. In the skill's example, each line of that list names the tool, the item, a date and the item's role, such as "initial decision thread" or "formal confirmation".